This `anthropic_access` sample shows what Access Transparency puts on the Compliance API Activity Feed after Anthropic's `Safeguards` team views one message for a safety review. The event sits at zero-based position 41 in the transparency log (beta). Four fields don't appear in it: `resource_details.parent`, `workspace_id`, `workspace_uuid`, and `user_profile_id`.

```json
{
  "id": "activity_013b013744txqZtFHLUaRqLr",
  "type": "anthropic_access",
  "created_at": "2026-06-08T17:12:09.812446Z",
  "accessed_at": "2026-06-08T17:12:06.478035Z",
  "organization_id": "org_0910d9133038914eta7i3vt",
  "actor": { "type": "anthropic_actor", "email_address": null },
  "resource_details": { "type": "message", "id": "msg_1234ABCD" },
  "accessor_department": "Safeguards",
  "reason_code": "safety_review",
  "organization_uuid": "5b236db4-3fb4-4bf3-a560-b5e266038a15",
  "transparency_log_leaf_index": 41
}
```